Rafael's employer controls which hosts Claude Code's sandboxed commands may reach, and domains he adds to his own allow list are ignored. He now wants to go the other way and block one of the approved hosts on his own machine, and he assumes his personal file will be ignored for that as well.

Blocking works differently. Claude Code merges `sandbox.network.deniedDomains`, the list of domains blocked for sandboxed commands, from every settings source the session loads. That holds even when `sandbox.network.allowManagedDomainsOnly` is set, the managed key that restricts the allowlist to managed entries. So Rafael can put this in `~/.claude/settings.json`:

```json
{
  "sandbox": {
    "network": {
      "deniedDomains": ["uploads.github.com"]
    }
  }
}
```

The host stays blocked even if an `allowedDomains` entry also matches it.